Three teams at a hotel-booking company, covering search, reviews and concierge chat, share one production cluster and one staging cluster. The platform engineer sketching their keyless Claude API access has counted six identity-provider registrations, one for each team in each cluster.

Workload Identity Federation usually needs fewer. The typical layout is one federation issuer (`fdis_...`, the registration of an OpenID Connect provider) for each environment: a production EKS cluster, a staging cluster and GitHub Actions would count as three separate issuers. The hotel company's two clusters therefore call for two.

Differences among teams belong in federation rules (`fdrl_...`), which bind an issuer to a service account. A single issuer can have many rules, one for each team, namespace or permission level. The engineer can attach three rules to the production issuer and three to staging, and each client names its rule in the exchange request.